Claude for iOS, listed on the App Store as Claude by Anthropic, lets users of consumer products such as Claude Free and Claude Pro rename or delete an individual conversation from the chat list. The user opens that list and, if the conversation isn't in the side menu, taps "View all" or "Show more." Touching and holding the conversation brings up "Rename" and "Delete." After tapping "Delete," the user taps "Delete" once more in a confirmation prompt.